Claude Academy's nonprofit data-handling and AI use policy tutorial takes an admin on a Claude Team plan about 30 minutes of their own time. It also needs a few days for staff to answer three questions that the admin sends out. On Team the work falls mostly to the admin, and whoever leads the organization signs the policy at the end.